Between the day a reviewer approves an Agent Skill and the day it ships, its `SKILL.md` or bundled scripts could be altered. An enterprise can detect such a change by recording a value computed from the reviewed Skill and checking it again when the Skill is deployed. That value is a checksum, and computing it for reviewed Skills and verifying it at deployment time is part of integrity verification.